**Q: I run ads. With the performance-report skill in Anthropic's Marketing plugin, how do the metrics differ between a campaign report and a paid channel report?**

They overlap but aren't identical. For a campaign report, the skill in the knowledge-work-plugins repository lists impressions and reach, click-through rate (CTR), conversion rate, cost per acquisition (CPA), return on ad spend (ROAS) or ROI, and total conversions, signups or leads. The paid channel report lists spend, impressions and clicks, CTR, CPC and CPM (cost per click and cost per thousand impressions), conversions and CPA, and ROAS. Spend, CPC and CPM appear only on the paid list, while reach and conversion rate appear only on the campaign list.